**CRIS on Bedrock: the prefix swap and the region rule**

CRIS is the label for regional endpoints on Amazon Bedrock's `bedrock-runtime` endpoint, which route Claude traffic through a specific geography. Using one takes two steps. First, replace `global.` at the start of the model ID with a regional prefix that the model takes, such as `us.`. Second, send the request to an AWS region that the prefix covers.

| Prefix | Example AWS region it covers |
|---|---|
| `us.` | `us-west-2` |
| `au.` | `ap-southeast-2` |

On Claude 4.5 and later models outside AWS GovCloud, regional endpoints cost 10 percent more than global endpoints.